`preserved-thinking-migration` is a subcommand of the `claude-api` skill, an open-source Agent Skill bundled with Claude Code. It finds and fixes the places where code edits conversation history and so invalidates preserved `thinking` blocks on the Claude API. Those blocks remain valid only while the `system` prompt, `tools`, and prior messages are unchanged. Open the repository that builds your requests in Claude Code and run:

```text
/claude-api preserved-thinking-migration
```